**Q: Our cost dashboard reads `usage.input_tokens` and `usage.output_tokens` from each Claude API response. We just turned on server-side fallback. Are those numbers now the total across both models?**

No, and your dashboard can undercount if it treats them that way. Under server-side fallback, the beta feature that retries a refused request on another model, the top-level `usage` counts cover one attempt only: the one that produced the message you received. Tokens from different models are never summed there.

The per-attempt record is `usage.iterations`. It lists each attempt with its model and token counts, so point your cost tracking at that array. Price each entry at the rates of the model it names, keeping in mind that a declined attempt reports tokens even when it isn't billed.